**Q: What scope does sending a text message through Zoom Contact Center take?**

The endpoint is called Send an SMS, and its scope is:

```
contact_center:write:sms:admin
```

That mapping comes from the granular OAuth scopes reference in the Zoom plugin for Claude, a partner-built plugin in Anthropic's knowledge-work-plugins GitHub repository, which pairs Zoom API endpoints with their permission strings. The scope reads as the `write` action on the `sms` resource, with the `:admin` suffix. Send an SMS is the only endpoint in the reference's Contact Center SMS group, and this is the only scope listed for it.